**Q: My Claude API request works fine until I add `thread` to it. Then I get `thread_unsupported_request`. What's clashing?**

The Messages API (`POST /v1/messages`) returns that code with HTTP status 400 when a request combines `thread` with something that Threads do not support. The clash can come from a field in the request or from a setting of your organization, so the cause may not be visible in your request body at all.

Look for `unsupported` in the error. When present, it names the culprit, though it isn't always there. You can then either send the full conversation without `thread`, or change the field that conflicts and keep using the Thread.